Outcome checks are the scoring part of a suite that measures cost against quality for a Claude workload. Each task gets one, for example that tests pass, that a ticket was closed, or that a row count is correct. The tasks themselves are a few pulled from production logs, weighted to resemble real traffic. Alongside the score, the suite records the cost per task.